# Worked example: inspecting Claude Tag before managing it

An engineer at a Claude Enterprise organization wants to bring a Slack workspace and one support channel under the Anthropic Terraform provider. She has Slack's IDs but no Claude Tag IDs. The provider reaches the beta Claude Tag API and sends its `experimental-claude-tag-2026-10-21` header itself, so she adds no header, though the API's rate limits, error codes, and setting values still govern her runs.

She begins with a survey. The plural data source `anthropic_beta_claude_tag_slack_workspaces` returns her workspaces that are set up, and `anthropic_beta_claude_tag_slack_channels` returns the channels set up in one workspace. For Bundles, which attach to channels or workspaces through Bundle targets, `anthropic_beta_claude_tag_bundles` lists the organization's Bundles and `anthropic_beta_claude_tag_bundle_targets` lists a given Bundle's targets. Each has a singular counterpart, named without the final `s`, that reads one item.

Next she needs the `slws_` ID that the workspace resource takes in `id`. The singular `anthropic_beta_claude_tag_slack_workspace` data source accepts `find_one_by`, which resolves that ID from Slack's own IDs. The singular channel data source does the same for the `slch_` ID.

She then reads the support channel twice. Without extra arguments she gets the settings stored on the channel. With `include_inherited = true` she gets the settings that apply once inheritance is taken into account.

The stored read shows `instructions` that someone wrote by hand. Because the channel is already set up, a first apply of a new channel resource would clear them if omitted, as a workspace's first apply always does. She imports both the channel and the workspace first and carries their values into `settings`.